The Intuition Pumps for Scientific Problem Ideation skill is a reference file, `01-intuition-pumps.md`, inside the scientific-problem-selection skill of Anthropic's bio-research plugin. It guides a scientist through structured prompts, called intuition pumps, for generating research ideas. Its instructions tell Claude to finish by producing a 2-page Problem Ideation Document. Page 1 of that document is headed Core Idea, and Page 2 is headed Critical Analysis.